An account director at an agency hands over two very different things for a client: a polished style guide and a stack of sales call transcripts. She wants to know whether they will be read the same way. In Tribe AI's Brand Voice plugin for Claude Cowork, the guideline-generation skill sends each kind to its own agent.

Documents are delegated to the document-analysis agent for heavy parsing. It extracts voice attributes, messaging themes, terminology, tone guidance and examples. Transcripts are delegated to the conversation-analysis agent for pattern recognition. That agent extracts implicit voice attributes, successful language patterns, tone by context and anti-patterns.

So her style guide goes to document-analysis, and the calls go to conversation-analysis, which looks for the voice implied by how people talk. The skill then merges both sets of findings into one guideline document.